An app that outgrows the customization offered by Zoom's ready-made video components can reach the engine beneath them. According to the Zoom plugin in Anthropic's knowledge-work-plugins repository, there are 80+ raw SDK events to listen to, with `user-added` as its example, and the raw Video SDK client itself is available. The Zoom Video SDK UI Toolkit exposes these through two calls, `uitoolkit.on` for events and `uitoolkit.getClient()` for the client:

```javascript
uitoolkit.on('user-added', (payload) => {
  // Listen to 80+ raw SDK events
});
const client = uitoolkit.getClient(); // Get raw Video SDK client
```